**Who needs a token to join a Cobrowse session**

A customer sharing a browser and a support agent viewing it each have to authenticate in a Zoom Cobrowse session, and each does so with a JWT (JSON Web Token) that is generated on the server. Neither role is exempt from the requirement. This rule comes from the Cobrowse SDK authorization reference, a file in the partner-built Zoom plugin in Anthropic's knowledge-work-plugins repository on GitHub.